A first-year associate, Caleb Novak, typed "tell me what's in these" after uploading the discovery documents for a vendor dispute to Claude. What came back looked too casual to show a senior attorney, and he began rewriting it into memo form himself.

The wording of the request explains the result. Without direction about form, Claude's output may default to more casual formatting. Asking for a "professional legal memo with clear sections" gives Claude a cue, and it responds with appropriate formality, proper section headings and citation style.

Caleb tries again: "Analyze these discovery documents and generate a professional legal memo with clear sections and proper citations to source documents." That phrasing signals a formal legal document. He still checks the citations, dates and quotes before the memo's content goes into any brief or client communication.